An admin dashboard that shows each Claude model's ID, readable name, token limits and supported features needs one place to get all four. That place is the Claude Models API. A backend written with the Anthropic Python or TypeScript SDK calls `client.models.list` to fill the whole table and `client.models.retrieve` to refresh a single row. Tooling without an SDK can send plain HTTP requests under `https://api.anthropic.com/v1/models/`, adding a model ID to the path for a single model, as in `https://api.anthropic.com/v1/models/claude-opus-4-8` for Claude Opus 4.8.